**Is there a separate endpoint for approvals and another for tool results?** *I found how to send a chat message to Claude Managed Agents in C#, but no "confirm" method.*

There is a single method for all three. In Claude Managed Agents (beta), user messages, tool confirmations and custom tool results are events, and each one goes to the session through `Send`. A small helper covers them:

```csharp
using Anthropic.Models.Beta.Sessions.Events;

var events = client.Beta.Sessions.Events;
Task Send(BetaManagedAgentsEventParams e) => events.Send(session.ID, new() { Events = [e] });
```

Only the object you pass differs: `BetaManagedAgentsUserMessageEventParams` for a message, `BetaManagedAgentsUserToolConfirmationEventParams` to allow or deny a paused call, and `BetaManagedAgentsUserCustomToolResultEventParams` for the output of a custom tool. `Send` accepts them all as `BetaManagedAgentsEventParams`.